**Q: Is adopting UI state in the email agent demo all-or-nothing? I'd rather try it on just my package tracking first.**

Starting with one feature is a supported path. Under the UI State and Components Specification for the email agent in anthropics/claude-agent-sdk-demos, UI state (persistent, structured data that React components render in the chat interface) is opt-in. It is optional and only used when explicitly accessed, which for actions and listeners happens through the `uiState.get` and `uiState.set` methods on their context.

The migration path for existing implementations names gradual adoption directly: you can migrate one feature at a time. You could move package tracking onto UI state now, and your other actions and listeners would continue to work without touching `uiState`.